A public library network has an internal catalog of Claude plugins, and its developer wants a "published by" column. His draft works out the publisher by comparing upload times against build-server logs.

The Plugins API for Claude Enterprise organizations already carries the answer. Plugins and versions that an API key creates have a `created_by` field. It holds the same `api_actor`, with the key's `apikey_` ID, that the Compliance API Activity Feed attributes the write to. He can fill the column by calling `GET /v1/organizations/plugins/{plugin_id}` with an Enterprise Admin API key that has the `read:plugins` scope, then mapping each `apikey_` ID to a pipeline name.

The column needs an empty state too, because a plugin's `created_by` is `null` when no creator is recorded.